An invoice-reconciliation tool shows "Done" whenever its agent goes quiet. Accountants report that some jobs marked done are half finished.

The tool runs on Claude Managed Agents, where `session.status_idle` means that the agent has stopped working and awaits input. Three situations produce it. The agent may be waiting for a `user.message` to continue. It may be blocked until the client sends a `user.custom_tool_result` (the result of a custom tool call) or a `user.tool_confirmation` (approval or denial of a paused tool call). Or the session may be paused because its budget cap was reached.

The `stop_reason` attached to the event tells why the agent stopped, so the interface should branch on it before choosing a label. For example, `stop_reason: requires_action` marks a session blocked on a custom tool result or a confirmation. Replies go to `POST /v1/sessions/{id}/events`.